The escalation-flagger skill in Anthropic's commercial-legal plugin (anthropics/claude-for-legal) expects a team's escalation matrix to have four columns: "Can approve", "Threshold", "Escalates to" and "Via". Its sample matrix has three tiers. A paralegal approves standard terms under $50K and escalates to counsel via Slack. Counsel approves non-standard terms within fallbacks under $500K and escalates to the GC via Slack or email. The GC handles everything else and escalates to the CFO/Board via a meeting. These figures illustrate the structure; the real thresholds come from the team's own practice profile.